**Is the Operations plugin required for a vendor risk review?**

The Operations plugin, which provides skills such as `/risk-assessment` and `/vendor-review`, is an optional step when setting up a vendor risk review in Claude Cowork. In organizations where an admin manages plugins, it may not be available yet. In that case the user skips adding it, and the prompt asking Claude to score the vendor's documents and write a go/no-go memo works without the plugin.